**`BetaManagedAgentsEventParamsOfUserToolConfirmation` and the two define-outcome constructors**

`BetaManagedAgentsEventParamsOfUserToolConfirmation` remains available in Claude Go SDK v2, the version for API version `2026-10-21`, with a shorter argument list: `type_` is removed. Two other beta Managed Agents event constructors change identically, `BetaManagedAgentsEventParamsOfUserDefineOutcome` and `BetaManagedAgentsDeploymentInitialEventParamsOfUserDefineOutcome`. The event's required `Type` field is now a constant that marshals as its one value, so delete the `type_` argument from existing calls to these three functions.